Where does a request run when it carries a linked customer's own access token? In Claude Platform's Linked billing beta, it runs in a workspace set on the OAuth app. This matters to an older app whose customers approved only the deprecated `org:billing_attribution` scope and have so far been billed as the operator service account. Before asking them to approve again with `billing:attribution offline_access` for tokens of their own, check that the app has this setting, which is called the default workspace.